Messages that begin with `Your GitHub organization` tell a Claude Code user that the organization's security controls are blocking Claude. Three controls have their own wording:

- `Your GitHub organization has an IP allowlist that is blocking Claude`
- `Your GitHub organization requires single sign-on`
- `Your GitHub organization's identity provider (Microsoft Entra ID) has a Conditional Access policy that is blocking Claude`

Each message names the control involved, and that control belongs to the GitHub organization or its identity provider.